**Q: My server logs show a few different user agents with "Claude" in the name. Isn't there just one Anthropic crawler?**

There are three, and each has its own job. ClaudeBot gathers data from the public web for model development. Claude-User fetches web content at the direction of people who are using Claude. Claude-SearchBot supports web search by improving the quality of search results.

Anthropic splits the work across separate robots so that website owners can see what each visit is for and make a choice per bot. You can allow the ones you want to reach your content and limit the rest. A site could, for instance, restrict ClaudeBot while leaving Claude-User and Claude-SearchBot free to visit.